**I'm rebuilding the Claude Desktop SSH settings folder inside a running container. The commands that create `/etc/claude-desktop-ssh.new` printed `these lines are not for this kind of /etc`. I figure that check is overcautious. Can I skip it and do the `mv` anyway?**

Stop instead. The repair depends on `mv` renaming the folders, but on an overlay or a share, as in most running containers, `mv` can copy and delete the folder instead of renaming it. The message comes from the check of the file system under `/etc` that runs before the new folder is made. To fix `/etc/claude-desktop-ssh` on such a host, rebuild the image, or remake that layer, so that root makes the folder and its files as at the first setup.